A grant writer at a nonprofit built a handy Claude workflow for budget narratives, and colleagues keep asking her to email them the file. She would like it to sit somewhere the whole organization can find it.

Claude Team and Enterprise organizations have a library for this. Users can submit a skill (a packaged workflow) or a plugin they've built to the organization's library so everyone can use it, using the "Publish to org" button.

Whether and how she can publish depends on the "Publishing" setting, found in the "Policy" tab of Organization settings > Plugins & skills. It has three options. "Requires review" means an owner approves each submission first, "Open" publishes submissions without review, and "Off" hides the "Publish to org" button from users.